Debugging a Claude Managed Agents (beta) session sometimes calls for the raw events in the exact sequence the server sent them, with the JSON of each. In the Claude Console's session viewer, that list covers the current thread and lives on the Events tab of the Inspector side panel. For the event deltas of a message, use its Deltas view, which exists for messages that streamed while you had the page open.